**Windows machine policy (`HKLM`) with unrecognized Claude Desktop keys**

A Claude Desktop machine policy (`HKLM`) on Windows that holds only keys the installed version doesn't recognize turns off the settings from the in-app configuration window, the Enterprise Admin Console, or a bootstrap server. The connection is among the settings turned off. The outcome differs if the policy also holds a key that the version recognizes: Claude Desktop then ignores the unrecognized key. Update the device before adding a key its version doesn't know.